The Helena by Enrich Labs connector has a stated limit: it does not provide AI image, video or audio generation. This connector links Claude to Helena, an autonomous AI marketing agent that drafts blog posts, landing pages and social media posts, among other work. The exclusion of those three kinds of generation is written into the plugin's Claude marketplace listing.